Before asking for money to build an AI helper for sellers, a customer support director at an online marketplace wants measured results from a company that has already done it. Anthropic's Grab case study supplies three numbers for Grab's Merchant AI Assistant, a Claude-powered advisor for the super-app's merchant partners in Southeast Asia. The merchant issue resolution rate rose by 5.7 percentage points. Inbound merchant conversations grew by 8%. Negative merchant sentiment fell by 25%. When she copies these into her proposal, the units matter: the resolution figure is a change in percentage points (written 5.7pp), while the other two are given as percentages. She should also attribute them properly, since they are the results that Anthropic's case study reports for Grab's own deployment.